Deep engine analysis of a chess game can take minutes, and students in a coaching app notice. While the agent's analysis tool grinds away, a question such as "what opening was that?" goes unanswered. When the written review does come, it lands on screen in one block after another wait.

Claude Managed Agents has a separate feature for each delay. Async tools let the agent keep working and respond to your messages while its tool calls run, so the student's question about the opening can get a reply during the engine analysis.

Event deltas address the second wait. They are live previews of the agent's response text, delivered on the session event stream while the model is still generating it. The app reads them from the stream and shows the review as it is being written.